`bundle_id` is the path parameter of the Claude Tag Get Bundle endpoint in the Claude API's beta organization API. It is a string that holds the identifier of the Bundle to retrieve, and that identifier starts with `capp_`. The value fills the last segment of the path:

```
GET /v1/organizations/claude_tag/bundles/{bundle_id}
```

A Bundle is a named set of access that Claude can use in a Slack channel or workspace.